**Worked example: tracing the time-matters sentence into a helper's prompt**

The Claude Cookbook notebook "Multi-agent teams under latency pressure and budgets" (September 18, 2026; Python, Messages API, default model `claude-fable-5-1`) ends with a wiring check that you run before adding your own tools. `TASK_TOOLS`, the list of tools you supply, is empty, so the team relies on the model's own knowledge. The test question therefore orders the lead agent to spawn one helper per sorting algorithm, which gives the run something to inspect. It is not meant as an example task.

**Step 1: the sentence is selected.** With `latency_pressure=True`, `run_team` picks this text:

```python
TIME_MATTERS = (
    "\n\nTime matters here: do not spend time that can be avoided, and the earlier a correct "
    "result is obtained, the better."
)
time_matters = TIME_MATTERS if latency_pressure else ""
```

The lead's task becomes `question + time_matters`.

**Step 2: the lead delegates.** It calls `create_subagents` with a `base_instruction` shared by all helpers and a list, `per_helper_instructions`, holding one brief each. The handler starts one helper per brief with `asyncio.create_task`, up to the `MAX_HELPERS` limit.

**Step 3: each task is built.** The expression is `f"{args['base_instruction']}\n\n{brief}".strip() + time_matters`. In the published run, the logged first message for `helper1` asked for average and worst-case complexity and stability in one short line, named "Algorithm: quicksort", and ended with the time-matters sentence.

**Step 4: the clock follows.** That helper's first clock line was `[elapsed 4s]`, while the lead's was `[elapsed 0s]`. Helpers share the lead's `clock` object and `show_clock` setting, so they read team time.

With a latency budget instead, `time_matters` is empty and the prompts gain no words. `TeamClock` holds the budget, and the clock line alone shows it.